**Matt Pocock's Skills: An Overview**

Matt Pocock's Skills is a plugin listed in the Claude marketplace at claude.com/marketplace/plugins/mattpocock-skills. It is a collection of 21 composable agent skills, and its stated purpose is to embed software engineering discipline into an AI-assisted workflow.

The plugin's listing positions it as an alternative to "vibe coding" and says that the skills enforce structured practices instead. It names five of these practices:

1. Grilling sessions stress-test the developer's thinking before any code is written.
2. Test-driven development (TDD) proceeds in red-green-refactor loops.
3. Code review is dual-axis, covering standards and spec compliance.
4. Domain modeling builds a shared vocabulary.
5. Spec and ticket generation converts conversations into actionable work items.

The listing explains why these practices are needed by pointing to four core failure modes that arise when working with AI agents: misalignment, verbosity, non-functional code and architectural decay. The skills are described as addressing all four.

Use of the plugin begins with one setup command:

```
/setup-matt-pocock-skills
```

A developer runs this command once per repo. It configures two things for that repository, namely issue tracking and documentation paths. Because setup is per repo, a developer who uses the plugin in a second repository runs the command there as well. After setup, the other skills are used through their own slash commands.